**Q: New to this. Can I manage user profiles on Claude Models on Google Cloud (Anthropic managed), including removing them?**

Mostly. The user profile operations supported on this platform are create, retrieve, list and update. The docs don't list delete for Claude Models on Google Cloud (Anthropic managed), so don't build on the assumption that removal works.

How you make the calls also matters, and you have two routes. One is to use the latest SDK client for your language. The other is to call the organization-level base URL, which Anthropic's page for this platform covers. Older clients fail: the Python SDK before 2.3.0, for instance, sends user profile calls to the workspace URL.